**The "transfer type" field in ASM output**

A "transfer type" field labels a liquid handler operation as, for example, "Aspirate" or "Dispense". The Field Classification Guide of the instrument-data-to-allotrope skill (bio-research plugin, anthropics/knowledge-work-plugins) says not to use it in Allotrope Simple Model (ASM) output. Transfer operations are instead paired into a single measurement with source/destination fields. The guide marks this pattern as wrong:

```json
[
  {"measurement identifier": "OP_001", "transfer type": "Aspirate", "volume": {"value": 26, "unit": "μL"}},
  {"measurement identifier": "OP_002", "transfer type": "Dispense", "volume": {"value": 26, "unit": "μL"}}
]
```